Plugins assemble the tool list for a small law office's filing assistant. One plugin contributes a home-made tool named `browser`, another adds Anthropic's web-navigation entry, and a third adds desktop control. The merged request comes back with an `invalid_request_error`, and the developer suspects that web and desktop control can't coexist.

They can. The Claude API lets the two client toolsets, each a fixed set of member tools that the application runs, be declared together in `tools`:

```json
[
  { "type": "computer_toolset_20260801" },
  { "type": "browser_toolset_20260801" }
]
```

The error comes from the name collision. The API rejects a tool named `browser` alongside `browser_toolset_20260801`, a tool named `computer` alongside `computer_toolset_20260801`, and two entries of the same toolset. Renaming or removing the home-made tool resolves it, and the merge step should also drop duplicate toolset entries.